A security lead at a long-standing Claude Enterprise customer intends to postpone his first code vulnerability scan until mid-November 2026, assuming his free period begins with that first run.

The clock on the Claude Security launch offer does not wait. Claude Security is in beta for Enterprise plans, and the offer gives up to $25,000 in credits in each of two consecutive months. Those months run whether or not the organization uses Claude Security.

Organizations that already had Claude Enterprise start on October 21, 2026. Their first month ends November 21 at 00:00 UTC and their second ends December 21 at 00:00 UTC. Organizations that sign up for Claude Enterprise after October 21 start on their sign-up day, with the offer ending December 31, 2026 regardless. Starting in mid-November would leave this lead only days of month one, whose unused credits don't carry over.